**Q: How do I remove a Claude Tag channel with Terraform, and what gets lost?**

Destroying an `anthropic_beta_claude_tag_slack_channel` resource removes the channel from Claude Tag, together with the sessions and memory that it had. The Anthropic Terraform provider guards against this by default: `deletion_protection` is `true` unless you set it, and Terraform then refuses to destroy or replace the resource.

Before destroying or replacing it, apply `deletion_protection = false` as its own earlier step. If Claude is on in the channel, apply `enabled = false` too. With sample Slack IDs:

```terraform
resource "anthropic_beta_claude_tag_slack_channel" "example_beta_claude_tag_slack_channel" {
  slack = {
    channel_id   = "C0456EFGH"
    workspace_id = "T0123ABCD"
  }
  settings = {
    enabled = false
  }
  deletion_protection = false
}
```

List in `settings` any other stored setting that should not be cleared by this apply.